Three Fable models (`claude-fable-5`, `claude-fable-5-1`, `claude-fable-5-2`), two Mythos models (`claude-mythos-5-1`, `claude-mythos-5-2`), three Opus models (`claude-opus-5`, `claude-opus-5-5`, `claude-opus-5-6`) and two Sonnet models (`claude-sonnet-5-5`, `claude-sonnet-5-6`) share support for one Claude Platform beta. Under it, a refused request that is retried on another model with the refusal's credit token is charged at cache read prices. These ten models make up the supported list for fallback credit, which requests turn on with `fallback-credit-2026-07-01`.